`tres-import-contacts`, a skill in the TRES Finance plugin for Claude Code, imports labeled contacts into TRES from a CSV or XLSX file. The file uses the headers Contact Name, Contact Address and Contact Tag. The skill parses the file, validates its rows and previews the imports, then applies `setCustomAccountName` / `setCustomAccountNameLabelTags` in batches, reporting progress and failures as it goes.